Type definitions come first for a developer at a construction estimating company who is adding Claude Code usage to an internal admin portal. He needs the full list of fields in one record before writing them.

In the Claude Code Analytics API, each item in the response's `data` array has seven dimensions, which describe what the record covers: `date`, `actor`, `organization_id`, `customer_type`, `terminal_type`, `subscription_type` and `is_remote`. It also has three groups of metrics. `core_metrics` is an object with sessions, lines of code, commits and pull requests. `tool_actions` is an object with accepted and rejected counts per tool. `model_breakdown` is an array, with tokens and estimated cost for each model used.

His types should allow `subscription_type` to be `null` and `actor` to be either a `user_actor` or an `api_actor`. The endpoint, `/v1/organizations/usage_report/claude_code`, requires Admin API credentials.